**Q: How do I ask for a number between 0 and 100 in an MCP form? And what if it has to be a whole number?**

Use `NumberSchema`, the numeric field type for forms that an MCP server requests through `elicitation/create`. Specification 2026-07-28 requires only `type`, which is either `"number"` or `"integer"`; choose `"integer"` for whole numbers. You may add `title`, `description`, `minimum`, `maximum` and `default`. A field covering your range looks like this:

```json
{
  "type": "number",
  "title": "Display Name",
  "description": "Description text",
  "minimum": 0,
  "maximum": 100,
  "default": 50
}
```

The bounds go in `minimum` and `maximum`, and `default` is itself a number, 50 in this case.